**Anatomy of two requests: before and after the summary**

Suppose a travel-planning chat on the Claude Messages API has two turns, and the second must reach Claude unchanged. Keep-tail compaction handles this: on-demand compaction condenses the earlier turns, and the newest ones follow the summary word for word. It is a beta, enabled by the header `compact-2026-09-04`.

**Request one: compact.** Every message in a compaction request gets summarized, so the second turn is withheld and the body contains only the first.

```json
{
  "model": "claude-opus-5-6",
  "max_tokens": 16000,
  "messages": [
    { "role": "user", "content": "Plan three days in Lisbon for me." },
    { "role": "assistant", "content": "Day 1: Alfama. Day 2: Belém. Day 3: Sintra." }
  ],
  "compaction": { "type": "summarize" }
}
```

The `compaction` field is what marks this as a request for a summary.

**Request two: continue.** Its messages have three parts, in a fixed order:

1. The compaction block that request one returned.
2. The second turn, copied from history without edits. Thinking blocks stay in.
3. The traveler's new `user` message.

The beta header goes on this request as well as on the first.

**Models.** The example uses `claude-opus-5-6`. The feature also supports `claude-opus-5-5`, `claude-opus-5`, `claude-opus-4-8`, `claude-opus-4-7` and `claude-opus-4-6`; `claude-sonnet-5-6`, `claude-sonnet-5-5`, `claude-sonnet-5` and `claude-sonnet-4-6`; `claude-haiku-5-5`; `claude-fable-5-2`, `claude-fable-5-1` and `claude-fable-5`; and `claude-mythos-5-2`, `claude-mythos-5-1`, `claude-mythos-5` and `claude-mythos-preview`. All eighteen are available on the Claude API, while other platforms can offer a shorter list.